**Q: So I locked down my Claude Managed Agents sandbox with `limited` networking, which felt great, and then I remembered that my data-cleaning agent installs a few libraries at the start of each run. Do I have to flip the whole thing to `unrestricted`?**

Keep `limited`. There is a dedicated setting for jobs that install packages, and you add it to the environment's networking config:

```yaml
allow_package_managers: true
```

`limited` is the preferred mode for Claude Managed Agents environments, and the idea is to allow only what the job requires. Since your agent installs packages, turn this setting on; for an agent that installs nothing, leave it out. `unrestricted` is reserved for agents that must reach hosts you can't list in advance, and package installation alone doesn't put you in that group.